XML format indicators are tags whose names describe a writing style, paired with an instruction for Claude to write inside them. They count among the particularly effective ways to control response format on current Claude models, including Claude 4.6 and later models and Claude Haiku 4.5. In this example the tag name itself spells out the style:

```text
Write the prose sections of your response in <smoothly_flowing_prose_paragraphs> tags.
```